An equity research associate pasted his notes on market segments into a slide box, and the result is a block of lines nobody can skim. The formatting standards of the pitch-deck skill in the Pitch Agent plugin (Anthropic's anthropics/financial-services repository) say to avoid unstructured text dumps and to break content into scannable bullet points. Their illustrative correct structure places a symbol before each category and indents the parenthetical examples beneath it:

```
✓  Consumer mobile and web language learning apps
   (Duolingo, Babbel, Memrise, Busuu)
✓  Online tutoring marketplaces
   (italki, Preply, Cambly)
```

The illustrated text dump has no symbols and runs everything on plain lines:

```
Consumer mobile/web apps (Duolingo, Babbel, Memrise, Busuu)
Online tutoring marketplaces (Preply, italki, Cambly)
```

He reworks his own segments into the first shape.